Provenance checks, caps, guardrails, and approval in a commerce agent can be tested without calling a model, and unit tests using `FakeClient` from `commerce_common/testing.py` handle them. What the model decides is left to evals, and those have to be written by the builder, since a case carries meaning only against that builder's catalog, orders, and fixtures. This is how the commerce-evals skill explains why the GitHub repository anthropics/commerce-agents includes no eval harness.